**Reading every page of an organization's tunnels**

When an organization has more MCP tunnels than fit in one response, a client of the Anthropic Admin API collects them in a loop. It sends the first call with no cursor, takes the opaque cursor string from the response, and sends it back unchanged until the response gives `null` in its place. The response field is `next_page` and the query parameter receiving it is `page`, both on `GET /v1/organizations/tunnels`.

```json
{
  "next_page": "page_MjAyNS0wNS0xNFQwMDowMDowMFo="
}
```

That List Tunnels endpoint is deprecated and lasts only through a migration window, so new integrations should use the Claude API's `/v1/tunnels`.